**mcp-server-fhir: What It Is and How It Runs**

mcp-server-fhir, kept in Anthropic's `anthropics/healthcare` GitHub repository, is a local Model Context Protocol (MCP) server that communicates over stdio. It gives an agent access to clinical data on any SMART-on-FHIR R4 endpoint, including Epic, Oracle Health (Cerner), MEDITECH, athenahealth, OpenEMR, HAPI and other conformant servers. To sign in, it uses the SMART client_id that an organization has registered with its electronic health record (EHR) system.

The project is experimental and pre-release. It is intended for evaluation against test or sandbox FHIR servers, it has not been validated for clinical use, and its write tools should not be pointed at a production EHR.

Because the server is a subprocess on the user's own machine, FHIR API requests pass directly between that process and the EHR. Tool results take a second path: once returned to the calling agent, they become part of the agent's conversation with its LLM provider. The server's README says to handle that leg under the appropriate agreement for the deployment, and adds that it is not compliance advice.

Distribution is through the `healthcare` plugin, whose `.mcp.json` wires the server via `${CLAUDE_PLUGIN_ROOT}`, so installing the plugin installs the server. Nothing is compiled. Node runs `src/index.mjs` as written, and the runtime uses node builtins only, with zero dependencies.

Developers who work on the server have four commands. `bun run dev` starts the node stdio server from `src/`. `bun install` fetches only the typecheck and test devDependencies, among them `@medplum/*`, which stands up a fake FHIR server for the HTTP tests. `bun test` runs the unit and security tests, and `bun run check` performs a `tsc --noEmit` typecheck of JSDoc types over `.mjs` files.